**An error response does not rule out a completed channel setup**

Seeing setup activity in the Activity Feed for a Claude Tag request that came back with a channel setup error is expected. Such a request finishes setting up the Slack channel before the error is returned, so it leaves the same two events as a successful one. One notes the setup and the other connects the channel to Slack's IDs: `ccr_agent_created` and `ccr_agent_slack_binding_created`.